"We reach four hundred families a year" has appeared in the shelter's materials for so long that Tom, its volunteer coordinator, pastes it into every letter. He could not say where the figure came from, and he would like to learn that a number is unsupported before donors read it.

The Claude Academy tutorial "Plan a year-end campaign with Claude" includes this moment. In its example, an operations lead prepares a year-end appeal with Claude Cowork, and before the appeal goes out Claude tells her that it can't find a source for one impact number, meaning a figure describing the organization's results. The warning arrives while the letter can still change. Working on the shelter's appeal in Claude Cowork, Tom can treat such a statement from Claude as his cue to trace the figure or remove it before sending.